A Grid workspace that isn't set up is a Slack workspace that your organization owns only through an Enterprise Grid (Slack's grouping of one company's workspaces) and for which Claude Tag holds no settings record yet. The Claude Tag API (beta, Claude Enterprise only) returns `404` when you filter List Slack Workspaces by its Slack ID, list its channels, or look up a channel in it that isn't set up. Setting up a channel there is still allowed, and that also sets the workspace up with no settings.